**Output of `cma-server-admin bootstrap`**

`cma-server-admin bootstrap`, the admin CLI command that creates an environment and key on a self-hosted Claude Managed Agents server, prints three `export` lines, a command that starts a worker, and the key's ID and expiry. The export lines and the key line look like this:

```text
export ANTHROPIC_BASE_URL='http://127.0.0.1:8400'
export ANTHROPIC_ENVIRONMENT_ID='env_...'
export ANTHROPIC_ENVIRONMENT_KEY='sk-ant-oat01-...'
# key id: 'etok_...'  expires: '...'
```

The key is shown only once, so store it with its ID and expiry in your secret manager. It stops working after 365 days and must be replaced before then.